Datapack-builder, the skill in Anthropic's Investment Banking plugin for building Excel data packs, lists data accuracy first among its critical success factors, under the label "Zero Tolerance for Errors." It tells Claude to trace each number to its source document with a page reference and to cross-check subtotals and totals for internal consistency. Claude is also told to verify that the balance sheet balances, meaning Assets = Liabilities + Equity, and to confirm that cash flow ties to balance sheet changes. According to the skill, "Failure on any point makes the deliverable unusable."